**Keeping users on Claude Opus 5.5 while waiting for an account confirmation on Amazon Bedrock**

An administrator of Claude Code on Amazon Bedrock whose organization can't have prompts and responses retained pins Claude Opus 5.5 for all users and holds off on Claude Opus 5.6 until the account is confirmed. That confirmation comes from the AWS or Anthropic account team. The request to them should also cover Opus 5.5 itself and every other model the sessions use. Neither the pin nor the confirmation is optional; together they are the procedure for zero data retention.